Priya leads engineering at a logistics startup and wants Claude to look over her team's GitHub pull requests. She has searched her repository settings for somewhere to enable this and found nothing.

The feature she wants is Code Review, and its switch is on claude.ai. It is turned on for the whole Claude organization in **Organization settings > Claude Ship**, at `claude.ai/admin-settings/claude-ship#code-review`.

Priya should check two things first. Her organization must qualify for Code Review. She also needs either the Owner role or the Claude Ship Admin permission in her Claude organization, and someone with that permission is called a Claude Ship admin. The same access is required later to change Code Review's settings. If Priya has neither, she needs an Owner or Claude Ship admin to turn Code Review on for her.